**Code review: who can assume the EFS ingest role?**

A reviewer at a company that will hold its own Amazon S3 bucket for Enterprise Frontier Safeguards (EFS) on Claude Platform opened the review copy of Anthropic's CloudFormation template and examined this trust statement:

```yaml
- Sid: AnthropicRolesAssumeWithExternalIdAndPurpose
  Effect: Allow
  Principal: {"AWS": "arn:aws:iam::804820989669:root"}
  Action: sts:AssumeRole
  Condition:
    StringEquals:
      aws:PrincipalOrgID: o-xxxxxxxxxx
      sts:ExternalId: {"Fn::If": [HasUserProfileId, {"Fn::Sub": "anthropic-efs:${OrganizationId}:${UserProfileId}"}, {"Fn::Sub": "anthropic-efs:${OrganizationId}"}]}
      sts:SourceIdentity: [anthropic-efs-ingest]
    ArnLike: {"aws:PrincipalArn": "arn:aws:iam::804820989669:role/anthropic-storage-broker-*"}
```

**Comment 1: the principal looks broad.** The conditions narrow it. The caller must be in account 804820989669, match `role/anthropic-storage-broker-*`, and belong to Anthropic's AWS organization. `o-xxxxxxxxxx` is a placeholder for that organization's ID, so the review copy is not for deployment. The read, maintenance, media-erasure and verify roles use the same structure.

**Comment 2: the external ID has two shapes.** `HasUserProfileId` is true when the `UserProfileId` parameter is not empty. In that case the ID is `anthropic-efs:${OrganizationId}:${UserProfileId}`; otherwise it is `anthropic-efs:${OrganizationId}`. `OrganizationId` is the Anthropic organization id, not an AWS Organizations id.

**Comment 3: the source identity names the job.** This role accepts `anthropic-efs-ingest` alone. The read role takes `anthropic-efs-read`, media-erasure takes `anthropic-efs-purge`, and verify takes `anthropic-efs-verify`.

**Comment 4: what a successful caller gets.** The role, `anthropic-efs-${RoleDigest}-ingest`, has `s3:PutObject`, `s3:AbortMultipartUpload` and `s3:ListMultipartUploadParts` under `slab/`, `media/`, `safeguards-data/slab/` and `safeguards-data/media/`. It also has `kms:GenerateDataKey` and `kms:Decrypt` on the bucket's key. It has no grant to get or delete objects.